While answering setup questions, an outside counsel types a numeric threshold from memory. It differs from the figure in a document she pasted a few minutes earlier. The `cold-start-interview` skill of the employment-legal plugin, in anthropics/claude-for-legal, tells Claude to catch this kind of mismatch before it is saved.

The instruction covers any specific rule citation, statute number, case name, deadline, threshold, jurisdiction or registration number that the user states, provided it is something Claude can sanity-check. The check comes before the fact is written into the configuration. If the statement conflicts with Claude's understanding or with something the user pasted, Claude is to surface it: "You said the threshold is X; my understanding is Y — can you confirm which goes in the profile? `[premise flagged — verify]`" She then confirms which value belongs in the profile.